**`retry-after` versus `anthropic-ratelimit-requests-reset`**

`retry-after` is the value to honor when the Claude Compliance API returns a 429. It gives the seconds to wait before the next request and might include a small safety margin beyond the window reset time in `anthropic-ratelimit-requests-reset`. In this response the wait is 25 seconds, although the reset is 23 seconds away:

```http
HTTP/1.1 429 Too Many Requests
date: Tue, 21 Apr 2026 14:38:02 GMT
retry-after: 25
anthropic-ratelimit-requests-reset: 2026-04-21T14:38:25Z
```

Should the header be absent, use exponential backoff: start at 1 second and double up to 60 seconds.